For workloads that read heavily from the prompt cache, the Sonnet models priced at $2 input and $10 output per million tokens on the Claude API are not equal in cost. A million cached tokens read on Claude Sonnet 5 cost $0.20, twice the $0.10 charged on Claude Sonnet 5.5 and Claude Sonnet 5.6. Cache write prices do not separate them, since all three charge $2.50 per million tokens for 5-minute writes and $4 per million for 1-hour writes.